# Forum answer: "Why can't I see what my subagents are doing?"

**Question.** My Claude Managed Agents session (beta header `managed-agents-2026-04-01`) delegates to several subagents. I stream `/v1/sessions/{session_id}/events/stream` and see them begin and finish, with little in between. Is my stream dropping events?

**Answer.** That behavior is expected. The endpoint you are reading is the session-level event stream, also called the primary thread, and it is a condensed view across all threads. For subagents it shows when work starts, when it ends, and blocking events such as tool permission requests. To examine one agent's activity, go to its session thread.

Finding the right thread starts with the thread listing, which returns every status unless you filter it. Add `statuses[]` once for each status you want:

```
?statuses[]=running&statuses[]=idle
```

That query leaves only running and idle threads in the result.

Some entries may not be subagents you delegated to. Each agent in a multiagent session has its own thread, and a workflow run creates threads as well. Check `workflow_run_id`: it holds a value only on a run's threads. Elsewhere it is `null`, which appears as `None` in Python and Rust, `nil` in Ruby, `Optional.empty()` in Java and `""` in Go.

The session `status` will not tell you which agent is busy, since it aggregates all agent activity. A single `running` thread makes the session `running`, and a running workflow run can keep it that way while none of its threads is working. You see `idle` when no thread is working and one is waiting on your client.